**`config-test` as an Inference hooks application value**

`config-test` is the `source.application` value on two kinds of Inference hooks request: connection tests and automatic circuit-breaker recovery checks. Traffic from Claude products commonly carries `claude-ai`, `claude-code`, or `cowork` in that field. These four are not a complete set, since `source.application` is an open string and new values may appear. The AI security server that a Claude Enterprise organization runs to issue verdicts must not reject a request because the value is unfamiliar.